**Recipe: one Python helper that sets every Claude cache breakpoint**

This helper for the Claude Messages API (Python SDK) builds a request with four explicit prompt cache breakpoints, each a `cache_control` marker that closes a cached segment. It expects `tools` and `history` without markers.

```python
MARK = {"type": "ephemeral"}


def ask(client, tools, instructions, documents, history, question):
    return client.messages.create(
        model="claude-opus-5-6",
        max_tokens=1024,
        tools=tools[:-1] + [{**tools[-1], "cache_control": MARK}],
        system=[
            {"type": "text", "text": instructions, "cache_control": MARK},
            {"type": "text", "text": documents, "cache_control": MARK},
        ],
        messages=history + [
            {
                "role": "user",
                "content": [
                    {"type": "text", "text": question, "cache_control": MARK}
                ],
            }
        ],
    )
```

**Tools.** The marker joins `name`, `description` and `input_schema` on the final tool alone, which is enough to cache all the definitions.

**System prompt.** Two text blocks keep the static instructions apart from the retrieved (RAG) documents. Instructions seldom change between requests, so they lead, and a document update leaves the tools and instructions caches valid.

**Conversation.** The newest user message uses block-list content to hold the fourth marker. Because the helper applies it at call time, the marker moves to each new final message. `history` can include `tool_use` and `tool_result` blocks.

**What two calls report.** The opening call reads nothing from the cache, so `cache_read_input_tokens` is 0, and all four segments are counted in `cache_creation_input_tokens`. A later call within the cache lifetime that adds only a user message writes that message plus the previous assistant turn. Tools, instructions, documents and the previous conversation are reported as cache reads.